**Worked example: a three-step task with Claude's bash tool**

A user asks Claude to install the requests library, write a small Python script that fetches a joke from an API, and run it. The application offers the bash tool (`bash_20250124`) on the Claude API, so Claude asks for shell commands in `tool_use` blocks and the application executes them. Claude can spread the job over three tool calls:

```text
1. {"command": "pip install requests"}

2. {"command": "cat > fetch_joke.py << 'EOF'\nimport requests\nresponse = requests.get('https://official-joke-api.appspot.com/random_joke')\njoke = response.json()\nprint(f\"Setup: {joke['setup']}\")\nprint(f\"Punchline: {joke['punchline']}\")\nEOF"}

3. {"command": "python fetch_joke.py"}
```

Step 2 writes the script with a heredoc, and step 3 finds `fetch_joke.py` waiting for it, because the session carries state from one command to the next. The application provides that continuity by starting a single long-lived bash process and running each command inside it. In Python, that is `subprocess.Popen` on `/bin/bash` with `stdin=subprocess.PIPE`, `stdout=subprocess.PIPE` and `text=True`. A quick test of persistence is to run `cd /tmp && pwd` and then `pwd`: both print `/tmp`.

Between steps, the application calls `client.messages.create` again. It passes `tools=[{"type": "bash_20250124", "name": "bash"}]` and the conversation so far: the user's request, the assistant message holding the `tool_use` block, and a `user` message holding the matching `tool_result`. A `stop_reason` of `tool_use` means another command is waiting for the same session, so the cycle repeats. The loop ends when Claude completes its answer instead of requesting a command.